**When an MCP image's bytes disagree with its declared type**

If an image is labeled `image/png` but its magic bytes (the identifying bytes in the file) reveal another format, a Model Context Protocol (MCP) consumer must refuse it. An unrecognized type is refused too, and only types on a strict allowlist are accepted. This check of type and contents happens before rendering, because revision 2026-07-28 treats the MIME type information accompanying `icons` as merely advisory.